**Checking a shared deck shortly before a meeting**

A colleague sends Daniel, a finance director, a deck an hour before an investment committee call. He has no time to study every slide. He needs to know where one chart's numbers came from and whether a particular topic is covered at all.

Claude for PowerPoint answers targeted questions about a deck, which helps when someone shares a presentation before a meeting. Daniel opens the deck and asks Claude in the add-in, "What data sources are cited on slide 7?" He follows with "Does this deck address regulatory risk?" For each question, Claude searches the content of the presentation and gives a direct answer. A question can point at a single slide, as the first one does, or at the whole deck, as the second does.